**What does "defense in depth" actually buy me when I pin the tenant ID in a Claude API federation rule?**

It protects you from a later edit. With Anthropic's Workload Identity Federation, the federation issuer record holds a tenant-specific URL such as `https://login.microsoftonline.com/<TENANT_ID>/v2.0`, which already limits accepted tokens to one Microsoft Entra tenant. That record can be changed after setup, though. If the rule also checks the tenant claim, the restriction survives such configuration drift:

```json
"claims": {
  "oid": "<full object ID of the managed identity>",
  "tid": "<TENANT_ID>"
}
```

Keep the `oid` match beside it. A `tid` check covers the tenant only and doesn't pick out an individual workload.